**Q: Someone told me Jamf's self-evaluation skill in Claude Cowork won't accept a vague answer and keeps asking for specifics. True?**

True, by the account Jamf software engineer Nick Benyo gave Anthropic. The skill guides engineers through a performance self-evaluation one competency at a time: it asks about a specific behavior, listens to the answer, then pushes for a concrete example. Under the old spreadsheet process, an engineer might write "I do thorough code reviews" and stop there. The Cowork skill follows up by asking what review, what feedback the engineer gave, and what changed because of it. When an engineer gets stuck, the skill can pull up their recently closed Jira tickets to jog their memory.